Priya, an IT coordinator for a parks department, signs in as the owner of her department's new Claude organization and sees a notice saying that work remains before her team can start. She wonders where the list of unfinished tasks lives.

That notice is the way in. Until a Claude for Government organization's setup is complete, the organization admin portal shows a banner reading **A few steps remain before your team can use Claude**. Clicking **Resume setup** in that banner opens the organization setup wizard, which takes the owner through the remaining items in order and shows which are already done. Priya clicks **Resume setup** and works through the steps. The banner stays in the portal until every required item is complete.